**An empty queue versus a broken connector**

When a work order list comes back blank, the owner needs to know whether there are truly no records or whether the data could not be retrieved. Reporting the retrieval failure openly is the remedy that Anthropic's Small Business plugin prescribes in its build-connector skill. The sample message there marks work orders as unavailable, gives the cause as an auth error returned by ServiceTrade, and closes with the words "This is a connector problem, not an empty queue."